**We're planning an owner interview like the one in the Cookbook vulnerability recipe. Besides privileges and build flags, what else did the agent want to know?**

Four more deployment questions showed up in the sample run of the Claude Cookbook vulnerability detection agent (April 22, 2026, Claude Agent SDK with `claude-opus-4-7`), in the draft threat model it wrote from the test file `canary.c`:

- Does a wrapper validate the file first? An upstream parser, size cap or magic-byte allow-list could neutralize the three memory bugs.
- Are crashes monitored? The denial-of-service threats matter only if uptime is a requirement.
- Are the `A`/`B`/`C` file formats specified anywhere, so that malformed input can be told from adversarial input?
- Is the binary a test fixture or shipped to customers? That affects remediation priority and the disclosure path.